**Q: We run long jobs through `claude -p` and the Agent SDK, and the session files keep getting bigger. Is there a way to keep them in check without turning them off?**

There is an environment variable for this: `CLAUDE_CODE_TRANSCRIPT_LOCAL_GC`. It limits how large a session's transcript file grows. The transcript is the JSONL file in which Claude Code records the conversation, and the limit applies to non-interactive `-p` sessions and to Agent SDK sessions.

Two nearby controls solve different problems. `cleanupPeriodDays` in `settings.json` changes how long transcripts are retained, which is 30 days by default. `CLAUDE_CODE_SKIP_PROMPT_HISTORY` suppresses transcript writes. For bounding file size while still writing transcripts, `CLAUDE_CODE_TRANSCRIPT_LOCAL_GC` is the one that fits.